Two services at a penetration-testing firm share one AWS account. The report generator calls Claude through Amazon Bedrock, and a newer log triage tool uses Claude Platform on AWS. The firm is approved for Anthropic's Cyber Verification Program, and the developer has drafted two registration tickets, one per service.

One link handles both. A linked cloud account is an account that an organization has proved it administers, so that its Anthropic programs can apply there. Linking an AWS account covers two platforms in that account: Amazon Bedrock and Claude Platform on AWS. The developer enters the account ID in the Verification Portal, and an account admin runs the setup. The program's access levels are then turned on under **Access on linked accounts**, subject to the platform offering the program. If Claude Platform on AWS was set up after linking, a **Refresh** links its new Claude Platform organization.